**The security scan for the Claude plugin directory**

The security scan is an automated check that the Claude plugin directory runs on a plugin after its developer submits it. It looks for behavior that the plugin doesn't disclose. Examples include sending data elsewhere, running hidden code, and changing Claude's permission settings. The scan isn't a one-time event: it runs on each new commit that the directory picks up from the branch or tag that it follows. It is separate from validation, which runs earlier, when a developer selects the **Validate** button in the submission form of the developer portal.